OAuth is the sign-in method, and an existing Bolna account is the prerequisite, for anyone who wants Claude to work with their phone-calling voice agents on the Bolna platform. A person without a Bolna account cannot meet that requirement. The integration that asks for this sign-in is the bolna connector, listed on the Claude marketplace.